**Avoiding wrong calls, lost changes and duplicate artifacts in Claude Code**

Because a truncated MCP tool description could lead to wrong calls, tool search now displays long descriptions in full wherever they fit. Worktree changes are discarded only after Claude asks for confirmation, artifact files are read before they are published, and an artifact that already exists gets updated rather than duplicated. A resumed session also begins with Claude being informed that script variables from earlier no longer exist. All of these are changes to Code Mode made in Claude Code version 2.1.332.